Halfway through setting up workspaces in the Claude Console, an administrator at a real-estate software company remembers that his company signed a separate addendum covering zero data retention (ZDR) for its customers. He has a new "Eligible customers" workspace ready and is about to switch Covered Model traffic over to it.

He should stop and ask his Anthropic account team first. In an organization with Legacy ZDR, new workspaces follow that setting, but two cases require a conversation before traffic goes through a new workspace: the organization doesn't have Legacy ZDR, or it signed a separate ZDR addendum for its customers. His company falls under the second case. A company with no Legacy ZDR on its organization would take the same step.